`cma_server-<old-version>.dump.age` and `cma-backup.agekey` are the encrypted database backup and its backup key in the restore commands for self-hosted Claude Managed Agents; replace both names with the real paths. The `age` encryption tool, version 1.4.0 or later, decrypts the backup. A restore also needs the old release's archive and settings, idle cleanup turned off, and disk space for two databases, since the current one remains until it's deleted. Kubernetes deployments add a database administrator login for creating, renaming, and deleting databases.